**Retention of Compliance API transcripts for Claude Science**

Compliance API transcripts of Claude Science sessions are kept for the organization's own retention period, which defaults to 6 years. In organizations that use customer-managed encryption keys, they are encrypted under the organization's key. These read-only transcripts exist on Enterprise plans with the Compliance API enabled, where coverage is in beta and some sessions aren't captured. The standalone Claude Science desktop app closed for Enterprise on January 8, 2027.